**How to review organization settings when setting up Claude Science in Claude**

Turning on Claude Science (beta) in Claude doesn't reproduce the configuration of the standalone Claude Science app, because most organization settings don't carry over. A Team or Enterprise admin can work through these checks during setup.

1. **Review four areas.** Check plugins, connectors, network access, and memory in Claude instead of assuming the app's choices still apply.
2. **Note what was left behind.** Settings for Modal, NVIDIA BioNeMo NIM, and custom connectors don't come over.
3. **Collect allowed websites.** Members can send you the list of websites they had allowed, and you can add those sites for the organization.
4. **Check the package mirror.** The organization's package mirror carries over to the virtual machine on members' computers. HIPAA organizations are the exception, and their mirror doesn't carry over.
5. **Tell members to reconnect SSH machines.** Where SSH is available, the organization's **SSH** setting carries over, but each member has to connect each machine again.
6. **Decide on Remote Control separately.** **Remote Control** is its own setting. It can stay off while SSH is allowed.
7. **Update custom roles.** If the organization uses custom roles and had the standalone app turned on, turn on **Connect to SSH hosts** for every role that needs SSH. That includes roles that never had the app, so build the list from who needs SSH now.

Steps 5 and 7 cover different things. The **SSH** setting applies to the organization and carries over, while **Connect to SSH hosts** is a permission on individual custom roles that the admin turns on.